# Design note: storing and editing conversation messages

A chat application that keeps its history as `MessageParam` values, the request message type in the Claude API SDKs, tends to attach IDs to them, copy them and edit them. In the SDK versions for API version `2026-10-21` the type is a union of per-role types, which affects all three habits.

**Attaching an ID (TypeScript, `@anthropic-ai/sdk` v1).** `interface StoredMessage extends Anthropic.MessageParam` stops working, because an interface can't extend a union, and a class can't implement one either. An intersection in a type alias keeps every role:

```typescript
type StoredMessage = Anthropic.MessageParam & { id: string };
```

If the store holds a single role, name that role's type, such as `UserMessageParam`.

**Editing (C#, `Anthropic` v13).** `Role` and `Content` on the union can be read and can't be assigned. Obtain the role's class with `TryPickUser`, `TryPickAssistant`, `TryPickSystem`, `Switch` or `Match`, and apply `with` to that object:

```csharp
var original = new UserMessageParam("First draft");
var edited = original with { Content = "Second draft" };
```

`Role` is a `MessageParamRole` (`BetaMessageParamRole` in beta), as in `message.Role.Value() == MessageParamRole.Assistant`. An editor for beta messages must handle a `null` `BetaMessageParam.Content`, since `Content` is optional on `BetaSystemMessageParam`.

**Copying (Go v2).** The union's fields are pointers, so a copy refers to the same message as the original:

```go
duplicate := message
duplicate.OfUser.Content = blocks // message changes too
```

In v1, assigning `duplicate.Content` touched the copy alone. To preserve the stored message in v2, build a fresh one: `anthropic.MessageParam{OfUser: &anthropic.UserMessageParam{Content: blocks}}`.